**What to put on the right side of an error-code comparison**

Checking a Claude API error's code or type goes wrong when the comparison value has the wrong form for the SDK. Ruby expects symbols, because `error_code` and `type` are symbols there. Java requires unwrapping first, because `errorCode()` and `type()` each come back inside an `Optional`. Go expects a constant, for example `anthropic.ErrorCodeEnforcedSpendLimitReached` against `apierr.ErrorCode()`. Rust expects a `Some` around a reference to the variant, as in this `match` pattern:

```rust
CallError::Api(error) if error.error_code() == Some(&ErrorCode::EnforcedSpendLimitReached)
```